**We're pinned to `claude-fable-5`. Is that too old for progress updates, and what else could we move to?**

It isn't too old: `claude-fable-5` is supported. Progress updates, the short notes written between tool calls for the person watching an agent, work on nine model IDs:

| Family | Model IDs |
|---|---|
| Fable | `claude-fable-5-2`, `claude-fable-5-1`, `claude-fable-5` |
| Mythos | `claude-mythos-5-2`, `claude-mythos-5-1` |
| Opus | `claude-opus-5-6`, `claude-opus-5-5` |
| Sonnet | `claude-sonnet-5-6`, `claude-sonnet-5-5` |

A move to any of the others keeps the feature available. Whichever you pick, showing the notes on the Messages API takes `thinking.display` set to `"updates"` and the `thinking-display-updates-2026-08-18` beta on each request, since the display setting is in beta. Claude Managed Agents has no such setting.